The description of scientific-problem-selection, a skill in the bio-research plugin of Anthropic's anthropics/knowledge-work-plugins repository, lists when the skill should be used. The cases are users asking to pitch a new research idea, work through a project problem, evaluate project risks, plan research strategy, navigate decision trees, or get help choosing what scientific problem to work on. It also gives five typical requests: "I have an idea for a project", "I'm stuck on my research", "help me evaluate this project", "what should I work on" and "I need strategic advice about my research".